**Two mistakes to avoid with block-form system prompts in C#**

C# code that sends Claude a system prompt as blocks tends to go wrong in two ways. One is guessing at a system-specific class and typing `SystemTextBlockParam`, which the Claude API C# SDK does not have. The other is assigning an array literal to `System`, which fails to convert to the `MessageCreateParamsSystem` union. A single form fixes both problems: ordinary `TextBlockParam` items inside an explicit `new List<TextBlockParam> { ... }`.

```csharp
System = new List<TextBlockParam> {
    new TextBlockParam { Text = "Keep answers under three paragraphs." },
},
```